BlueFlame AI views its partnership with Anthropic as crucial to realizing its long-term vision, according to Anthropic's case study of the financial services company. COO Henry Lindemann said, "The partnership between Anthropic's horizontal technology and BlueFlame's vertical application delivers the best of both worlds to clients." BlueFlame uses Claude to give lean investment teams institutional-grade analysis capabilities.